# Two skill paths that `PreToolUse` does not see in Claude Code

Hooks in Claude Code are handlers, such as shell commands or HTTP endpoints, that run automatically at set points in a session. `PreToolUse` is the event that fires before a tool call. Skills create two situations in which something happens without `PreToolUse` firing, and each has an event of its own.

The first is direct invocation. A `PreToolUse` hook whose matcher names the `Skill` tool fires only when Claude itself calls that tool. A person who types `/skillname` bypasses it. `UserPromptExpansion` covers this path: it runs at the moment a typed command expands into a prompt, before that prompt reaches Claude. Its purposes are to stop particular commands from being invoked directly, to supply context for one skill, and to record which commands people use.

The second is the injected command, a shell command that executes while a skill, or a command such as `/security-review`, is loading. Inside a skill's file, one is written as `` !`<command>` `` or placed in a ` ```! ` block. `PreToolUse` hooks don't fire for these. `PreSkillShellCommand` runs just before each one, so a logging or blocking script already attached to `PreToolUse` has to be registered on this event as well to reach them.

`PreSkillShellCommand` needs Claude Code v2.1.332 or later, and that requirement holds in the desktop app and the VS Code extension too. Earlier versions run injected commands without calling the hook, so the update comes before the hook is added. The `requiredMinimumVersion` setting can enforce a minimum version.